**Test plan for a Python client that uses the Claude API advisor tool (beta)**

The advisor tool lets the model that serves a request consult a second model, whose answer comes back in an `advisor_tool_result` block. All five cases below run on Claude Fable 5.2, one of the four models (with Claude Opus 5.6, Claude Sonnet 5.6 and Claude Mythos 5.2) where the history-editing check is enforced for every account.

```python
def send(client, request, extra_betas=()):
    response = client.beta.messages.create(
        **request, betas=["advisor-tool-2026-03-01", *extra_betas]
    )
    request["messages"].append({"role": "assistant", "content": response.content})
    return response
```

**Case 1: history is complete.** Assert that the appended turn holds all of `response.content`, with no `advisor_tool_result` block filtered out. Over raw HTTP, assert the header `anthropic-beta: advisor-tool-2026-03-01`.

**Case 2: tool removed, no thinking blocks in the history, nothing pending.** Expect success. Old `advisor_tool_result` blocks are accepted because the beta is still sent, and the model cannot call the advisor on that turn.

**Case 3: tool removed too early.** Omit the tool while an advisor call is pending, meaning after `pause_turn` or with `tool_use` in the same turn. Expect a 400.

**Case 4: tool edited with thinking blocks in the history.** Remove the tool, or change its `model` or `caching`. Each is an edit to `tools` that invalidates those thinking blocks, so expect a 400.

**Case 5: the opt-out persists.** Repeat case 4 with `thinking.block_binding.prefix_mismatch_behavior` set to `"drop_block"` and `thinking-binding-controls-2026-08-01` passed in `extra_betas`. The edit is now allowed. Then assert that the client sends both on each following request, since the setting is required on the editing request and on every later one.